List Plugin Installation Settings is a beta endpoint of the Claude API, called with the `GET` method:

```
GET /v1/organizations/plugins/{plugin_id}/installation_settings
```

It returns the installation settings of an organization-owned Plugin, the settings that say which members the Plugin is for. The list is ordered by creation time, so the most recently created setting appears first. The Plugin whose settings are listed is the one given as `{plugin_id}` in the path.